**Q: My understanding is that a Claude for Manufacturing dashboard doesn't query its database when someone opens it, and the numbers are already in the HTML. Correct?**

A: Correct. These live dashboards are static pages. During a run, the skill reads the stored records, computes every figure in code and bakes the results into the HTML it publishes; opening the page never triggers a database call. The plugin's rules give three reasons. The page opens with no consent prompt, it works for anyone the user later shares it with, and the figures block, which lists the computation behind each number, still covers every number on the page.